To approve a TV or kiosk for Zoom access, a person picks up a phone or computer, visits zoom.us/activate, types the code that the device is displaying and clicks "Allow". The Zoom plugin's OAuth flows guide illustrates the device's prompt as "Go to zoom.us/activate" followed by "Enter code: ABC-DEF". These are the user-facing steps of the Device Authorization Flow, and the displayed code is the `user_code` returned by the Zoom OAuth server.